**`/feedback` as the fallback for a failed transcript share**

The `/feedback` command in Claude Code sends the session transcript together with your description of what happened. Use it after Claude Code prints `Couldn't share the transcript.`, which means a share accepted from a survey prompt didn't complete. If other requests are failing at the same time, check your network connection as well. Note that `/feedback` is unavailable in some environments.